# Design Note: Keeping an MCP Server Usable as the Protocol Changes

This note covers two kinds of change that a Model Context Protocol (MCP) server maintainer has to plan for: peers on other protocol revisions, and features that are on their way out.

**Peers on other revisions.** An MCP server is not limited to one version. Clients and servers MAY support multiple protocol versions simultaneously, which makes this a permitted design and not a requirement. One dividing line matters when choosing which versions to support. Revisions `2025-11-25` and earlier are handshake-based, whereas in `2026-07-28` each request declares its own version. If our server must interoperate with clients that implement those older revisions, the specification's Backward Compatibility guidance is the place that covers it, and it likewise covers clients that need to reach older servers.

**Features scheduled for removal.** Apart from the status of a whole revision, a single feature of the specification can be marked Deprecated under the feature lifecycle and deprecation policy. Deprecated does not mean gone: the feature is still part of the specification, but it is scheduled for removal. Every Deprecated feature either documents a migration path or states that none is required.

**Proposed practice.**

1. Record which protocol versions the server supports, and mark any that are handshake-based (`2025-11-25` or earlier).
2. Check the features we use against the deprecated features registry, which lists what is currently Deprecated.
3. For each match, read the documented migration path and plan the work. Where the feature states that no migration is required, note that and close the item.